Leo manages a warehouse-inventory product and has a mixed pile of changes: one new feature, a finished project, a shuffled ranking and a delayed launch. A sister team also needs a plan from nothing. He is unsure which of these count as something he can ask for.

All of them map onto the five operations of the roadmap-update skill in Anthropic's Product Management plugin. Add item puts a new feature, initiative or work item on the roadmap. Update status changes the status of existing items. Reprioritize changes the order or priority of items. Move timeline shifts dates for items. Create new roadmap builds one from scratch. In the second step of its workflow, the skill tells Claude to ask what the user wants to do, and each operation comes with its own questions, such as why a date is moving.